Old incident threads keep piling up on a backend developer's team, and nobody can say which ones are still open. Anthropic's oncall-kit defines an incident lifecycle with four states, with the full text in `templates/ONCALL.md`. Two count as open, `active` and `stale`, and two count as closed, `mitigated` and `resolved`.

The fictional web-shop policy in `examples/run1-webshop/ONCALL.md` shows how a team fills in the timing during the Interview phase of setup. There, a stale nudge comes after **24h** of quiet and requires three-leg evidence, and the handoff "zombie list" window is **72h**. Those numbers are the made-up team's choices. The example also states that humans move all states, so the developer's teammates, not the agent, would be the ones marking an incident mitigated or resolved.